Access Transparency has three triggers on Claude Platform and on Claude Models on Google Cloud (Anthropic managed). It starts for a workspace when you turn on Enterprise Frontier Safeguards (beta) there, attach a customer-managed key, or turn off Anthropic Human Review. Each trigger affects only that workspace. The feature keeps a record of Anthropic personnel access to the data it covers, and there's no turning it off later. Different rules apply in an organization that carries customers' traffic when you offer EFS to customers.